mcp-proxy, Anthropic's proxy in an MCP tunnel, does not hot-reload its `config.yaml`. The only thing it reloads by itself is `tls.cert_file`. Per the `/create-docker-mcp-tunnel` command, every config change needs this step:

```bash
docker compose restart mcp-proxy
```

Running `docker compose up -d` alone is not enough, since it does not recreate the container when only a file's contents have changed.